The `onboarding` skill of the Claude for Manufacturing plugin expects users not to know some answers, and notes that this is very common for rates, machining data and time config alike. In that case it tells Claude to record a marked placeholder together with its assumption, add the item to the gaps list of missing items and move on without blocking setup. A placeholder source clock is never acted on as verified: a skill that would correlate data across it refuses and reports the alignment gap.